**`ultrathink` in a Claude Code skill**

`ultrathink` is a keyword that requests deeper reasoning when a Claude Code skill runs. A skill is a `SKILL.md` file of instructions that Claude uses when relevant or that a person invokes with `/skill-name`. The word can go anywhere in the skill content.

```yaml
---
name: migrate-component
description: Migrate a component from one language to another
---

Migrate the $0 component from $1 to $2.
Preserve all existing behavior and tests. ultrathink
```

Invoking `/migrate-component` with this content carries the request for deeper reasoning.